**Q: How detailed must endpoint definitions be in the clinical-trial-protocol skill's FDA template?**

They should be succinct but precise. The FDA clinical protocol template in Anthropic's anthropics/healthcare repository asks for definitions of the endpoints that address the study's primary objective and secondary objectives. Its examples include specific laboratory tests that define safety or efficacy, clinical assessments of disease status, assessments of psychological characteristics, patient-reported outcomes, behaviors and health outcomes. Include the study visits or time points at which data will be recorded or samples obtained. If applicable, also describe how the endpoints will be adjudicated.